An engineering manager at a hotel chain hears that the guest-support agent feels slow and follows steps too rigidly. Its main instructions have accumulated rules for a long time, and the housekeeping, billing and loyalty teams each maintain their own pieces. He wonders who should clean up what.

Anthropic's October 22, 2026 article on folding subagents suggests `/claude-api prompt-audit`, a Claude API skill that flags instructions written for older models and proposes fixes as a diff. Run on the system prompts, it can find rules that were added for an earlier model and now make the agent slower or more rigid. The article adds that each team's DRI, the person who owns that team's skills, can run it on the team's own skills and tool descriptions. So the central team can audit the system prompt while the billing DRI audits billing's material.